The organizer of a university seminar series wants to rename one online session. The department's programmer asks whether he has to resend the date, the length and every option just to alter the title.

He does not. According to the rest-api skill of the Zoom plugin, a partner-built Claude plugin in anthropics/knowledge-work-plugins, `PATCH https://api.zoom.us/v2/meetings/{meetingId}` supports partial updates, meaning the request body only needs the fields being changed. The skill shows two cases through `updateMeeting`, its Node.js helper that sends the PATCH request:

```javascript
// Only update topic
await updateMeeting(accessToken, meetingId, {
  topic: 'New Topic'
});

// Only update settings
await updateMeeting(accessToken, meetingId, {
  settings: {
    waiting_room: true,
    mute_upon_entry: true
  }
});
```

The first call covers the renaming. The second sends nothing but a `settings` object holding `waiting_room` and `mute_upon_entry`.